The address `mcp.makebox.ai` is where the connector bundled with MakeBox's lead follow-up plugin connects. Anyone checking what that Claude marketplace plugin, Lead Follow-Up for GoHighLevel, links to will find this one connector among its included parts, next to its skills. The connector's name is Makebox Ghl.